The **Helper script** on the **Connection** page and the **OTLP headers helper script** on the **Telemetry & updates** page are Enterprise Admin Console fields that need extra attention before a Claude Desktop third-party (3P) organization manages Claude Code from the console. An organization that uses either one has to install the script for Claude Code in the terminal. Working in Claude Desktop isn't proof enough, since the same script can fail in the terminal. Organizations that use neither script can skip this requirement.